Eligibility for Enterprise Frontier Safeguards (EFS) comes before the terms. The beta is open only to eligible organizations, so on Claude Platform on AWS an organization that Anthropic hasn't approved has to apply first and accept the terms afterward. One group can skip the step of accepting terms: organizations whose Anthropic account team has already given them access to EFS.